Beta status changes several names in TypeScript code that lets the Claude API summarize old context through compaction (Fable / Mythos 5/5.1/5.2, Opus 4.6+, Sonnet 4.6+). A regular chat uses `client.messages.create` and `Anthropic.MessageParam[]`. The compaction version sends a flag in `betas` and switches to the beta counterparts:

```typescript
const messages: Anthropic.Beta.BetaMessageParam[] = [];
messages.push({ role: "user", content: "Plan a garden layout with me" });

const response = await client.beta.messages.create({
  betas: ["compact-2026-01-12"],
  model: "claude-opus-5-6",
  max_tokens: 16000,
  messages,
  context_management: { edits: [{ type: "compact_20260112" }] },
});
```

Text blocks in that response are typed as `Anthropic.Beta.BetaTextBlock`.